**My colleague said Anthropic's Claude Code finance webinar has actual demos, including one on moving COBOL to the cloud. Is that right?**

Your colleague is correct. Anthropic's on-demand webinar "Claude Code in Financial Services: From Analyzing Data to Modernizing Legacy Systems" includes live demonstrations of real-world applications, and migrating legacy COBOL systems to the cloud is one of them. Two more applications are named for the demonstrations: analyzing massive trading datasets and creating forecasts. Together they span both halves of the webinar's title, with trading data and forecasting on the analysis side and COBOL migration on the legacy systems side.